**How should my app tell Claude that files changed on disk behind its back?**

Append a mid-conversation system message. In the Claude Messages API, that is an entry with `role` `"system"` placed in `messages` where the fact becomes relevant, on a supported model such as `claude-opus-5-6`:

```json
{ "role": "system", "content": "utils.py changed on disk." }
```

The `system` role presents the note as an operator-level fact from your application, not as something the end user said. Other state changes that your application detects fit the same pattern: the user toggled an auto-approve setting, the available tools changed, or the remaining token budget fell below a threshold. Earlier messages stay the same, so the cached prefix still matches.